A deployment script for a candle shop's order-tracking agent generates fresh random secrets on each run. During review, a developer notices that it would also replace the value that protects stored credentials, and no other copy exists.

The script needs fixing before it runs. A self-hosted Claude Managed Agents server with `store.backend: postgres` encrypts stored credentials in the database with `store.credentials_encryption_key`, set only through the environment as `CMA_STORE__CREDENTIALS_ENCRYPTION_KEY`. If the only copy of that key is overwritten or lost, the credentials that it encrypted are lost with it.

The script should reuse the existing key, and the team should keep a second copy. For a deliberate key rotation, the environment-only `CMA_STORE__CREDENTIALS_ENCRYPTION_KEYS_RETIRING` holds earlier keys that the server can still decrypt with. That setting needs `store.credentials_encryption_key` to be set as well.